**Admin API tunnel cert archive call is now marked deprecated. Is our existing integration already broken?**

It still works for now. Existing integrations with the Claude Admin API's Archive Tunnel Certificate endpoint (`POST /v1/organizations/tunnels/{tunnel_id}/certificates/{certificate_id}/archive`) continue to function with the `anthropic-beta: mcp-tunnels-2026-05-19` header and the `org:manage_tunnels` scope. That support lasts only for the migration window, after which the beta endpoint will be removed. Its successor for MCP tunnels is `/v1/tunnels` on the Claude API, which takes a different header, `anthropic-beta: mcp-tunnels-2026-06-22`, and a WIF token carrying a different scope, `workspace:manage_tunnels`.